A property manager's developer, Chioma, has an agent that handles maintenance requests one by one: read, categorize, assign a contractor, close. She wants old requests condensed regularly and needs a starting number for how large the history may grow first.

With SDK-based automatic context compaction (`compaction_control`, Anthropic Python SDK 0.74.1 or later), that number is the threshold: once token usage exceeds it, the model writes a summary and the history is replaced with it. The Claude Cookbook tutorial of November 24, 2025 recommends starting with an aggressive threshold of 5k-10k tokens if the workflow has clear per-item boundaries, as hers does.

The condition matters. Tasks requiring extensive historical context call for higher thresholds. Chioma starts within 5k-10k, monitors when compaction triggers, verifies quality and adjusts. Server-side compaction is the recommendation for Opus 4.6.